To get more room for quick responses, the developer of a code-review bot plans to send half the pull requests to Claude Opus 5.6 and half to Claude Opus 5.5. The idea is that two models would mean two separate allowances.

For fast mode, the plan adds no room. Fast mode is the option that yields up to 2.5x higher output tokens per second at premium pricing, and it has its own rate limit apart from the standard ones. On platforms where both Claude Opus 5.6 and Claude Opus 5.5 have fast mode, the two models share one fast mode rate limit. Requests sent with `speed: "fast"` to `claude-opus-5-6` and to `claude-opus-5-5` count against the same limit, so the bot's capacity planning should add them together. Exceeding the limit returns a `429` error with a `retry-after` header.